**Shrinking only the bulky tool results in a Claude API agent loop**

To drop a huge claims ledger from history while keeping short tool results intact, prune on the client. Server-side context editing substitutes a generic placeholder for a whole result, while client code can write its own extract. The Claude Cookbook does this in Python with a 2,000-character cutoff:

```python
def keep_extract(content):
    if len(content) < 2000:      # small: untouched
        return content
    rows = content.count("\n")   # bulky: count rows
    return f"[claims ledger: {rows:,} rows reviewed; full listing dropped after use]"
```

If the model runs a preserved thinking check, this rewrite counts as editing history and the following request may be rejected. Use server-side edits there, or remove the affected thinking blocks while pruning.